Speed questions about the Claude API come in three forms, and each has its own Claude Platform page. To see how Claude models compare on latency, read Models Overview. To let the model know that time matters and give it the elapsed time, read Cost Optimization, even though its title is about cost. To measure latency and find the ways to bring it down, read Reduce Latency at `https://platform.claude.com/docs/en/test-and-evaluate/strengthen-guardrails/reduce-latency.md`.